**Goal: everything a group's members did, via the Compliance API. For each data type, do I filter or join, and on what?**

Start from the `user_id` on each group member record, which is the standard `user_...` identifier and needs no conversion.

- The Activity Feed accepts it in `actor_ids[]`, and the chat list and remote session list accept it in `user_ids[]`.
- Local sessions have no user filter, so join on each session object's `user.id`.
- User-owned remote session objects also hold the matching value in `user.id`.
- Agent-owned remote sessions put the human's ID in `started_by_user.id` instead.

That last field carries an ID only when one was recorded, so some agent-owned sessions can't be tied to a member this way.